**Getting a live transcript of a Zoom meeting from Linux**

Producing a real-time transcript of a Zoom conversation requires meeting audio to reach a transcription service while people are talking. One design has a bot authenticate and join with the Zoom Meeting SDK for Linux, turn on raw recording, and take PCM 32kHz audio from the callback `onMixedAudioRawDataReceived`. The audio goes to the transcription service, and the transcript is stored. The Zoom plugin for Claude, in `anthropics/knowledge-work-plugins`, describes this architecture in "High-Level Scenarios for Meeting SDK Linux" under the name Transcription Bot.